A runner host in a Claude Code self-hosted environment is the machine or container where the runner process executes cloud sessions, and it must run Linux or macOS. Windows isn't supported in this role; run the runner in a Linux container instead. The limit applies only to the runner host. Developer workstations are unaffected because sessions start from claude.ai in a browser. Self-hosted environments are in public beta on Team and Enterprise plans.